**Our legal department is deciding how to hook up mail and scheduling to the legal plugin from Anthropic's knowledge-work-plugins repo. My understanding is that it comes with Google's tools for those, and Microsoft is the alternative. Have I got that right?**

Yes. For the calendar category, which the Legal Productivity Plugin's files refer to with the placeholder `~~calendar`, the included MCP server is Google Calendar. For the email category, written `~~email`, the included server is Gmail. Microsoft 365 is listed as another option for both calendar and email, so a team that keeps its mail and schedules in Microsoft 365 can connect an MCP server for it in those categories.